**Q: Some of our Claude Code cloud sessions need big machines, others small. Can the self-hosted orchestrator tell my `spawn-runner` hook which size a session wants?**

Yes, with `--hook-label <label>=<values>`. It forwards a session's `--metadata` label to the hook as `CLAUDE_RUNNER_META_<LABEL>`. List the values you permit, and repeat the flag for each label:

```
--hook-label size=small,large --hook-label cpus=1..64
```

A spawn request carrying any other value blocks the session from spawning. Fixed-fleet runners ignore labels, though, so one of them can still take that session.

The flag requires `--min-idle 0` (no pre-warmed standby runners) and Claude Code v2.1.328 or later, and every orchestrator replica needs identical `--hook-label` settings. Self-hosted environments are in public beta on Team and Enterprise plans.